The Keel plugin lets Claude build and backtest strategies for Hyperliquid crypto perpetual futures, and its Claude marketplace listing sets limits on what Claude can do through it. In the listing's words, "Claude can't move money, place orders, or run a strategy with real capital." Starting and stopping strategies is left to the user, who does both in the Keel web app.